Who checks a file path before anything is read or written? The developer of a pinball-repair assistant, which keeps notes on each machine between chats, assumed that the platform screens such requests. The memory tool on the Claude API is client-side: Claude sends a request in a `tool_use` block, and the developer's application executes every operation against its own storage. Safeguards are therefore the developer's job.

A malicious path such as `/memories/../../secrets.env` can reach files outside `/memories`, so the handler must validate every path in every command. It can confirm that paths start with `/memories`, resolve them to canonical form, and reject `../` or the encoded `%2e%2e%2f`. In Python, `pathlib.Path.resolve()` and `relative_to()` help. Capping file sizes and periodically deleting files that haven't been accessed in a long time also fall to the application.